**We were early adopters of MCP tunnels in claude.ai, and I honestly can't remember if ours dates from the research preview. How would I tell, and does it matter for deleting it?**

It matters: with a research preview tunnel, read "Upgrading from research preview" before you begin the Claude Enterprise removal steps.

The tunnel's page in claude.ai gives it away. Look for any one of three signs:

- a **Beta** badge
- the label **Beta token**
- no **Connect tokens** section at all

A single sign is enough. The last is easy to overlook because it's an absence, so check for that section deliberately. Since removing a tunnel is permanent, do this check before removing any connectors or stopping the stack.